**Web search: inconsistent use across requests**

Web search, a server tool on the Claude API, is costly for prompt caching when an application enables it on some requests and disables it on others. Each toggle invalidates the system and messages caches. A further risk exists on models with preserved thinking: adding the web search tool also invalidates the thinking blocks after the edit, and a request that sends those blocks back can get a 400 error. Changing tools by appending a message avoids that error.